Shoppers using a bike retailer's support chat see their own questions printed twice in the transcript. The developer confirms that each question was sent once, yet the feed from the agent contains two entries for it.

This is expected in Claude Managed Agents. Events that the client sends to a session, such as `user.message` and `user.interrupt`, can wait in a queue behind earlier events. While one waits, its `processed_at` field is `null`. Once the agent processes it, the field holds an ISO 8601 timestamp. The same event therefore shows up on the stream twice, first with `null` and later with the timestamp.

The chat should keep one bubble per `event.id`. The sighting with `null` marks the bubble as queued, and the sighting with a timestamp updates that bubble to processed. One exception applies: a `user.interrupt` sent while the session is paused at its budget never appears.